To add Claude API access to a PHP project, run a single Composer command that requires the package `anthropic-ai/sdk` with the constraint `^1.25.0`:

```sh
composer require "anthropic-ai/sdk:^1.25.0"
```

What this installs is the Anthropic SDK for PHP. Two conditions apply alongside the command: the PHP version has to be 8.1.0 or newer, and the project needs an HTTP client that follows the PSR-18 standard. Where no such client is installed yet, `composer require guzzlehttp/guzzle` supplies one.